# Four Misconceptions About Prompt Engineering for Claude

**"A failing eval means the prompt needs rewriting."** An eval is an empirical test of an application's output against its success criteria. Prompt engineering is the best answer to some failing evals and unmet criteria, but not to all of them. If a Claude application is too slow or too expensive, moving to a different model is sometimes the simpler route to better latency and cost.

**"Editing can start now, and measurement can wait."** The order runs the other way. Clear success criteria, ways to test empirically against them, and a first draft prompt are the starting conditions for prompt engineering. A developer who lacks them should spend time putting them in place before trying to improve anything.

**"The techniques have to be collected from many places."** Anthropic gathers all Claude prompting techniques on one page, "Prompting best practices". Its coverage runs from clarity and examples through XML structuring, role prompting and thinking to prompt chaining. It is maintained as the living reference, and it is the page to start from.

**"Anthropic's GitHub tutorial has the final word."** The tutorial at https://github.com/anthropics/prompt-eng-interactive-tutorial is an example-filled introduction to prompt engineering fundamentals. It was written for Claude 3 models, however. At any point where its advice departs from "Prompting best practices", a developer should go with the best practices page.